**How should I share the SPIRE token between spiffe-helper and my app in a Kubernetes pod?**

*My app calls the Claude API through Workload Identity Federation (WIF), and I'm unsure about volumes.*

Run spiffe-helper, the utility that fetches and refreshes the JWT-SVID identity token, as a sidecar container. Give it and your application a shared `emptyDir` volume with `medium: Memory`. Because the volume is memory-backed, the bearer SVID is never written to the node's disk.

Three steps complete the wiring:

1. Mount the host's SPIRE Agent socket into the sidecar.
2. In both containers, mount the shared volume at `/var/run/secrets/anthropic.com`.
3. On the application container, set this environment variable:

```bash
ANTHROPIC_IDENTITY_TOKEN_FILE=/var/run/secrets/anthropic.com/token
```

That path assumes the helper's `cert_dir` is `/var/run/secrets/anthropic.com` and `jwt_svid_file_name` is `token`.